A toy store owner working in Cowork is ready to pick among three drafts for her Jun 9 post, but one of the images in the scrolling preview will not appear.

The canva-creator skill from Anthropic's small-business plugin sets an order of fallbacks. Its first choice is the native Cowork carousel, which renders Canva's autofill result directly through the connector's authenticated session; Claude lets it render and adds a text prompt below asking which design to use. If the carousel doesn't render, or one position is broken, Claude embeds the permanent PNG export URLs instead. The final fallback is a link to the design's edit page in Canva:

```
https://www.canva.com/d/{design_id}
```

At no point does Claude re-embed `design.canva.ai` URLs, since those thumbnails expire within minutes.